**I'm new to multi-agent setups. When a L'Oréal employee types a data question, what does Claude itself actually do?**

Claude acts as the main orchestrator, the component that directs the other agents. In L'Oréal's conversational analytics system, described in a Claude Platform case study, it orchestrates 15+ specialized agents that together transform a question written in natural language into data insights and visualizations.

The job has three parts. Claude first determines which specialized agents to engage, based on what the user asked. It then coordinates the work those agents do. Finally, it synthesizes their results into a clear answer, with data visualizations to support it.